# Reading an egress log: why Claude Code machines contact different hosts

Three machines running Claude Code show different outbound hosts. Each difference follows from the session type or the provider.

| Machine | Setup | Host seen |
| - | - | - |
| A | Interactive CLI, Anthropic API, just updated | `raw.githubusercontent.com`, `http-intake.logs.us5.datadoghq.com` |
| B | Non-interactive job, Amazon Bedrock | Neither of those |
| C | Claude Desktop Code tab, `googlesource.com` checkout | A `*-review.googlesource.com` host |

**Machine A.** The changelog feed for `/release-notes` lives on `raw.githubusercontent.com`. Nobody ran the command, but interactive sessions also fetch the feed in the background at startup if the cached changelog doesn't cover the running version yet, as on the first start after an update. The Datadog host receives optional operational telemetry events. Claude Code sends them only when the CLI uses the Anthropic API or an LLM gateway at `ANTHROPIC_BASE_URL`, and `DISABLE_TELEMETRY` or `DO_NOT_TRACK` turns them off.

**Machine B.** Non-interactive sessions never fetch the changelog, and the same is true of cloud sessions. The telemetry events aren't sent when the CLI is configured for Amazon Bedrock, Google Cloud's Agent Platform, or Microsoft Foundry.

**Machine C.** This is a Gerrit change lookup. It happens when a Claude Desktop Code tab session starts or resumes on a trusted checkout whose `origin` is a `googlesource.com` host. Claude Code asks that host's `-review` server, anonymously and once per start or resume, for the open change that matches the `Change-Id` of HEAD. A terminal session on the same checkout would skip the lookup, as all other session types do, and Claude Code contacts no other Gerrit host. `CLAUDE_CODE_DISABLE_NONESSENTIAL_TRAFFIC` switches it off.